A JWT that declares `none` or an HMAC algorithm must always be refused by an authorization server accepting workload authorization grants from Claude Managed Agents (beta, by request). The acceptable algorithm is whichever one the issuer's signing key itself specifies, `ES256` at present, and the value in the grant's `alg` header has to be identical. To know which issuer key to verify against, read the grant's `kid` header.